`/workspace` and `/mnt/memory` are shared among sessions when a self-hosted Claude Managed Agents worker (beta) follows the example Python webhook handler. That handler executes every claimed work item inside one process, and items from separate webhook deliveries run at the same time. The sessions involved therefore see a single filesystem, both directories included. Sessions that attach the same memory store are the case that calls for isolation.